**Q: Someone told me that because our company connects Claude for Word through Microsoft Foundry, we lose skills completely. True?**

Only partly. When Claude for M365 (the Excel, PowerPoint, Word, and Outlook add-ins) connects through a third-party platform such as Microsoft Foundry, Amazon Bedrock, Google Cloud Vertex AI, or an LLM gateway, one kind of skill is missing: the Skills from your Claude settings.

Three other kinds of these reusable task recipes remain available:

- built-in skills
- skills your admin provides
- skills you upload

For the current status of each connection mode, check the feature comparison in "Use Claude for M365 with third-party platforms."